The LiteLLM gateway's OpenAI-format routes, `/chat/completions` among them, discard the empty events in a Claude stream. The Claude API sends those textless events, such as empty `thinking_delta` events, to keep the stream open while Claude thinks. With them removed, a long stretch of thinking can end in a timeout. Apps that never display thinking summaries are exposed to this as well.